An engineering manager at a logistics startup sees her team's spending on its AI coding tool and wonders whether to tell everyone to use it less. A developer points her to "Maximizing the value of your Claude Code sessions," an article by Lydia Hallie that Anthropic published on August 14, 2026, on how to run efficient sessions in Claude Code.

Hallie argues against a blanket cut. In her words: "Being efficient with tokens doesn't mean using fewer of them overall. It means making sure the ones you do use go towards the thing you actually asked for." Tokens are the units Claude Code usage is billed in.

The article covers what decides the price of a token and what decides how many a session sends. Its practical habits include running `/clear` between tasks, setting model and effort before starting, and @-mentioning files.